**Q: I'm the designer on our Claude integration, and I've started sketching screens where customers consent to Linked billing, pick a budget and disconnect. Which of these do we have to build?**

Those three actions don't happen in your product. With Linked billing, a beta feature of Claude Platform OAuth, customers approve your app, set any spend cap for it (a monthly limit on what your app can bill them), and unlink it on Anthropic's pages. Anthropic also sends them emails.

Once a customer has approved your app, later changes go through their Linked platforms page at platform.claude.com/keys/linked-platforms. That's where they raise or lower the cap or unlink your app. Your design time is better spent explaining the feature and pointing customers to that page, and your engineers should plan for actions that your app can't see.